**A planner that misjudges its helpers**

Marcus runs a small research agency. He has one helper agent for searching the web and another for reviewing documents, each with detailed instructions, and he expected the planning agent to know what those instructions say.

A Claude Managed Agents orchestrator (beta `managed-agents-2026-04-01`) can't see its workers' system prompts. Its `create_agent` tool takes an agent name and a task string. Everything it believes about how workers behave comes from its own system prompt.

Marcus therefore describes the workers in the orchestrator's system prompt and keeps that description in agreement with the workers' actual prompts. Nothing on the server enforces the match, so each edit to a worker prompt calls for a check of the orchestrator's. Because he has several worker types, he also names each one explicitly in the orchestrator's prompt.